The label members see in Claude's left panel for their organization's search project comes from a name the Owner types on the final setup screen, with "Ask" placed in front of it in the pattern "Ask [Name field]". A description goes in on that same screen, and "Finish set up." completes the process. Earlier in the flow, an Owner who wants extra tools can browse the Connectors directory through "Select another MCP" or choose "+ Add custom connector". Both sit under "+ Add more" in the setup for enterprise search, a Team and Enterprise plan feature.